**Q: I'm building an app where users and Claude work on a draft together. Did Anthropic release anything meant for changing just one part of a file?**

Anthropic introduced the `text_editor` tool for this purpose on March 13, 2025, in the same announcement as its token-saving Anthropic API updates for Claude 3.7 Sonnet. The tool is designed for applications in which users collaborate with Claude on documents. With it, Claude can make targeted edits to specific portions of text, whether that text sits in source code, documents, or research reports. Anthropic said that editing this way reduces token consumption and latency while also increasing accuracy.